**Q: I've seen stop sequences demonstrated with a counting toy example. What are they good for in an actual application built on Claude?**

Stop sequences are strings, sent as a list in the `stop_sequences` parameter, that end Claude's response as soon as one is generated. Their job is to control the length or the endpoint of a response. The Claude Academy course on Claude with Google Cloud's Vertex AI names four uses where they are particularly helpful:

- Limiting the length of a list.
- Stopping at a specific marker or delimiter.
- Creating consistent output formats.
- Preventing overly long responses.

The counting demo illustrates the first use: "Count from 1 to 10" with `stop_sequences=[", 5"]` returns "1, 2, 3, 4".